A crossword publisher's proofreading agent was meant to check clues against the house dictionary file, but its notes cite an online encyclopedia. The developer never asked for internet access. The whole tool configuration is one line:

```json
{ "type": "agent_toolset_20260401" }
```

In Claude Managed Agents, that bare entry enables all eight built-in tools, and `web_fetch` and `web_search` are among them. The environment's `networking` setting does not necessarily hold them back: of its choices, only `limited` restricts the two web tools.

The fix is to name both tools in `configs` and disable them:

```json
{
  "type": "agent_toolset_20260401",
  "configs": [
    { "name": "web_fetch", "enabled": false },
    { "name": "web_search", "enabled": false }
  ]
}
```

The six remaining tools, `bash`, `read`, `write`, `edit`, `glob` and `grep`, stay available for working with the dictionary file and the puzzles.